`Files.copy` from `java.nio.file` writes a file downloaded with the Anthropic Java SDK to disk. Its arguments are `response.body()`, the destination path and `StandardCopyOption.REPLACE_EXISTING`. The `HttpResponse` that `client.files().download(params)` returns is declared as the resource of a try-with-resources statement. Here `params` stands for the download parameters and `path` for the target location.

```java
try (HttpResponse response = client.files().download(params)) {
    Files.copy(
        response.body(),
        Paths.get(path),
        StandardCopyOption.REPLACE_EXISTING
    );
} catch (Exception e) {
    throw new RuntimeException(e);
}
```